After reading the whole session, a board game publisher's administrator concludes that his rules-question agent did nothing wrong. Risk detection in Claude Managed Agents flagged one of its sessions, and he believes the flag is an error. He'd rather clear it than keep a private list of flags to ignore.

A mistaken flag can be dismissed. The agent's findings are grouped by session, so he finds the row for that session, opens its menu (⋯), and clicks **Dismiss session**.

He gets no second try, since a dismissal can't be undone. Before clicking, he can recheck the evidence under **From the transcript** in the expanded finding, and he can open an excerpt and click **Open session** to read the full session again.